A bank's cloud architect has defined roles such as "analyst" and "engineer" on the app registration for her team's own internal API. She wants the gateway to give each role different limits when employees use Claude on their desktops. Her first attempt used Claude Desktop on 3P with the Microsoft Foundry provider and `inferenceFoundryBaseUrl` pointing at the gateway.

That route doesn't match her goal. With in-app sign-in, the Microsoft Foundry provider sends the gateway each user's Entra ID token issued for the Azure Cognitive Services audience, the same token Microsoft Foundry would receive. To have users sign in against your own API's app registration, for example to map app roles to gateway policy, configure Claude Desktop on 3P with the gateway provider and its Entra ID sign-in rather than the Microsoft Foundry provider.